After a Slack search turns up a relevant message, three questions may remain open. If a result shows a user ID and the person needs identifying, the call is `slack_read_user_profile`. If the message belongs to a thread, the full context comes from `slack_read_thread`. If the neighbouring messages matter, they can be read through `slack_read_channel` with `oldest`/`latest` timestamps. These follow-up steps are prescribed by the slack-search skill in the Slack plugin of anthropics/knowledge-work-plugins.